**Can an event's fields tell you how it was logged?**

Not when the optional ones are absent. An Access Transparency event that lacks `user_profile_id` might seem to call for schema `0x01`, yet an organization's beta transparency log on the Claude Platform does not choose per event. It stamps all new entries with whichever schema it is currently writing and keeps doing so until it moves to the next. The same profile-less event becomes a `0x02` entry if the log is writing `0x02` at that time. This schema marker, the first byte of each entry, is the leaf version.